**Do I have to zip my custom Skill before sending it to the Claude API, or can I send loose files?**

Either works. Uploading is what makes a custom Agent Skill (a folder with a `SKILL.md` plus supporting files) available in your workspace, and the Skills API takes a zip archive or individual file objects. To archive a folder named `financial_skill/`, run:

```bash
zip -r financial_skill.zip financial_skill/
```

Pay attention to naming, because each file is identified by the file name you attach to it. In a cURL request that name comes from the `;filename=` suffix, and in the SDKs it comes from the file name arguments.